**Q: I grouped the Claude Enterprise cost report by `claude_tag_user_id`. The IDs match none of our claude.ai users and the sum looks low. Bug?**

Both are expected. In the legacy `GET /v1/organizations/analytics/user_cost_report` endpoint, `claude_tag_user_id` is the Slack user ID (for example `U0123ABCDEF`) of the member that Claude Tag (Claude in Slack) usage is attributed to, not a claude.ai user ID. It is populated only when `claude_tag_user_id` is in `group_by[]`.

The value is null for usage that isn't Claude Tag and for Claude Tag usage not attributed to a single user, such as `monitoring` usage and `proactive` usage that Claude initiated. Per-user rows can therefore sum to less than the Claude Tag total. The endpoint requires a Claude Enterprise plan and an API key with the `read:analytics` scope.